**Q: Artifact listing stops at 25 items. TypeScript Agent SDK. How to get more?**

Twenty-five is what the `Artifact` tool's `"list"` action returns at most when no `limit` is given. Setting `limit` changes the maximum number of artifacts in the listing, and it accepts values from 1 to 200:

```json
{ "action": "list", "limit": 100 }
```

Check your SDK version before going high. Any `limit` above 50, including the 100 shown here, requires Agent SDK v0.3.292 or later, so 50 is the ceiling on older releases. The only other field allowed on a list call is `scope`. The `Artifact` tool, which publishes and lists hosted artifact pages, is off by default in Agent SDK sessions.